AWS Step Functions, Workflows for Google Cloud and CI/CD platforms keep their own execution state, logs and results. A Model Context Protocol (MCP) server in front of such a system can therefore be a thin wrapper over its API, and an agent, which is fallible, need not be made responsible for polling. Enabling this was a goal of SEP-1686 (Tasks), created 2025-10-20, which stands as a historical record of the experimental tasks feature shipped in the `2025-11-25` specification.